**Q: My service runs on Azure with a managed identity. Where do I start on the Anthropic side so it can call the Claude API?**

Start in the Claude Console. Open the Workload identity page at `platform.claude.com/keys/workload-identity`, click **Connect workload**, and select the **Microsoft Entra** tile. This sets up Workload Identity Federation, in which your workload trades a token issued by Microsoft Entra ID for a short-lived Anthropic access token.

The wizard creates three resources for you. It registers the federation issuer (the record for your Entra tenant), creates a service account, and creates a federation rule that matches the claims in your Entra token. If you prefer to script the setup, send the same values to the Admin API instead of entering them in the wizard.